A project engineer is tidying results before a design comparison. Six of her conveyor bracket versions either would not build or were never attempted, and she is tempted to delete those lines.

The design-space-explore skill in Anthropic's Claude for Manufacturing plugin tells Claude never to drop a failed or skipped row from the variant manifest, the record with one row per CAD variant. Rows with status `regeneration_failed` or `skipped` stay beside the `generated` ones.

A manifest that lists only what worked describes a design space narrower than the one actually explored. The `trade-study-report` skill, which scores variants from the manifest, would then score against that narrower picture without knowing it was incomplete. Keeping her six rows lets the comparison reflect everything the run covered.